**Partial streamed output is absent from transcripts**

Text that streamed to a client just before it dropped the connection will not be found in the Compliance API transcript of that local session (a Claude Enterprise session on a user's machine). A response is not captured when its request is canceled or its connection is closed ahead of completion. The assistant turn is still listed, with nothing in `content` and a `provenance.type` of `content_unavailable`. User-role turns never get this treatment. The `provenance.reason` to look for is `client_aborted`.